**Q: What actually triggers a rule with `paths` in Claude Code? Only edits?**

Edits are one trigger among several. A path-scoped rule, meaning a file in `.claude/rules/` whose frontmatter has a `paths` list of glob patterns, loads when Claude uses the Read, Write, or Edit tool on a file that matches one of those patterns. Simply reading the file is enough.

Certain Bash commands trigger it too. If Claude views a matching file with a command that counts as a read, such as `cat` or `head` on a single file, Claude Code loads the rule. Changing a file through the shell is different: a command such as `sed -i` on a matching file doesn't load the rule.